**Q: I'm giving some of our custom roles their own default model in Claude Enterprise. That's purely an admin setting, right? Nobody else needs to know?**

Tell your budget owner. A per-role default model is one that a custom role carries, overriding the organization default for that role's members, and it marks the point where your spend settings begin. Models use tokens differently and therefore cost different amounts to run. Since most members stick with the model they see when starting a new task, the default steers most of your spend. A heads-up to the person who owns the budget is the recommended step whenever you set default models by role.